Inside an email-drafting tool, one TypeScript helper copies any message in the thread and gives it a new set of content blocks. It compiled for months and stops compiling on Anthropic TypeScript SDK v1.

The helper treats all roles alike, but in v1 `MessageParam` is `UserMessageParam | AssistantMessageParam | SystemMessageParam`, and the system type allows only a string or text blocks as content (plus `tool_addition` and `tool_removal` blocks in `beta`). Code that handles a message of any role must check `role` before it replaces or adds content blocks:

```typescript
// Before
const copy: Anthropic.MessageParam = { ...message, content: blocks };

// After
const copy: Anthropic.MessageParam =
  message.role === "system" ? message : { ...message, content: blocks };
```

Here system messages pass through untouched. A `role` check is also required before reading `clear_at` or `output_config`, which in `beta` exist only on the system type.